**Control calls in the Zoom Virtual Agent web lifecycle**

"Control calls" is the name the Zoom plugin's virtual-agent skill gives to step four of the Zoom Virtual Agent web lifecycle. The Zoom plugin is a partner-built Claude plugin in anthropics/knowledge-work-plugins. Five calls are listed:

- `open`
- `close`
- `show`
- `hide`
- `endChat`

They are executed after event listeners have been registered in step three, and they come before the optional refresh of user variables with `updateUserContext()`.